A Zoom RTMS client can tell which kind of media the server has sent from the message type, a number between 14 and 18. Audio arrives as 14, video as 15, screen share as 16, transcript as 17 and chat as 18. In the `RTMS_MESSAGE_TYPE` enum documented by the partner-built Zoom plugin for Claude, those values are named, in the same order, `MEDIA_DATA_AUDIO`, `MEDIA_DATA_VIDEO`, `MEDIA_DATA_SHARE`, `MEDIA_DATA_TRANSCRIPT` and `MEDIA_DATA_CHAT`.